A news summarization pipeline spreads traffic across `claude-opus-4-6` and `claude-opus-4-8`, on the assumption that each version brings its own allowance. The developer can check that assumption with the Rate Limits API, which reports limits per rate limit group, where several model versions share a single set of limits. Calling `/v1/organizations/rate_limits` requires Admin API credentials. In an example response, the group whose `display_name` is "Claude Opus 4.x" contains:

```json
"models": [
  "claude-opus-4-5",
  "claude-opus-4-5-20251101",
  "claude-opus-4-6",
  "claude-opus-4-7",
  "claude-opus-4-8"
]
```

All five strings count against one set of `requests_per_minute`, `input_tokens_per_minute` and `output_tokens_per_minute` limits. With that grouping, alternating between Claude Opus 4.6 and Claude Opus 4.8 adds no capacity. The pipeline should budget per group and read its own organization's response, because `models` changes when Anthropic moves a model between groups.